**Building a "thinking off" switch for Claude Sonnet 5.6**

*I'd love a toggle in my app's settings: thinking off, or capped at some token count. We use Claude Sonnet 5.6. I just send `disabled` or a budget, yes?*

Neither works on that model. Claude Sonnet 5.6, Claude Opus 5.6 and Claude Opus 5.5 accept no thinking setting other than adaptive. The Claude API returns a 400 error if the `thinking` parameter uses `disabled`, and it does the same for `budget_tokens`.

For these three models, send the adaptive form, shown here for the Python SDK:

```python
thinking={"type": "adaptive"}
```

Leaving `thinking` out is also valid, but it is not an off switch: on Opus 5+ and Sonnet 5+, omission gives adaptive thinking. The form `thinking: {type: "enabled", budget_tokens: N}` belongs to models older than Opus 4.6 and Sonnet 4.6.